Spinach AI in the Claude Marketplace

Spinach AI is one of the plugins listed in the Claude marketplace on claude.com. A plugin in this sense is an add-on that connects Claude to an outside service, and the service here is the user's Spinach AI meeting history. The listing carries a one-line description of the product, "The system of action for conversation data," and offers an "Add to Claude" link that opens in a new tab.

The listing names three kinds of material that become available once the connection is made: summaries, key decisions and action items from team syncs. It presents these as reachable directly within the user's workflow. With that material connected, the listing says, a user can put questions to Claude about recent discussions, keep track of tasks that are still open, and recall specific details of a project.

Three tools make up the plugin, and their names are written exactly as follows:

- TestConnection
- Search
- Fetch

The marketplace entry gives these names without describing their parameters or outputs. The capabilities described above are the listing's own claims about the plugin.